**Razorpay listing in the Claude marketplace**

The Razorpay listing in the Claude marketplace on claude.com presents a plugin under the tagline "Turn Claude into your Razorpay Dashboard Assistant". The listing says that merchants can access their Razorpay merchant data directly from Claude. An "Add to Claude" link appears on the page, followed by a short description and a list of the plugin's tools.